**Is it true that a CMEK key policy on Claude Platform on AWS always has to name each workspace's compartment ID?**

No. Listing compartment IDs is one option for customer-managed encryption keys (CMEK), and it's the one the sample AWS KMS key policy follows. It limits encryption and decryption to the workspaces you list:

```json
"StringEquals": {
  "kms:EncryptionContext:anthropic:compartment_uuid": ["<COMPARTMENT_UUID>"]
}
```

Add one compartment ID per workspace to that array, and include every workspace the key is already attached to.

To open the key to every workspace in the account, delete that `StringEquals` entry and keep the `ArnLike` entry on `aws:SourceArn`. The statement's condition then reads:

```json
"Condition": {
  "ArnLike": {
    "aws:SourceArn": "arn:aws:aws-external-anthropic:*:<AWS_ACCOUNT_ID>:workspace/*"
  }
}
```

Here `<AWS_ACCOUNT_ID>` is the AWS account that hosts your organization.